# Worked example: a command-line limerick printer that reports its token count

A small PHP script should ask `claude-opus-5-6` for a limerick through the Claude API, print the words while they are being generated, and finish with the number of output tokens. The Anthropic PHP SDK (v0.5.0 or later for this call style) covers all three steps in one loop.

```php
use Anthropic\Lib\Streaming\MessageAccumulator;
use Anthropic\Messages\RawContentBlockDeltaEvent;
use Anthropic\Messages\TextDelta;

$stream = $client->messages->createStream(
    model: 'claude-opus-5-6',
    maxTokens: 64000,
    messages: [
        ['role' => 'user', 'content' => 'Write a limerick about a lighthouse'],
    ],
);

$accumulator = MessageAccumulator::forMessages();
foreach ($stream as $event) {
    $accumulator->accumulate($event);
    if ($event instanceof RawContentBlockDeltaEvent && $event->delta instanceof TextDelta) {
        echo $event->delta->text;
    }
}
if (!$accumulator->isComplete()) {
    throw new RuntimeException('The stream ended early');
}

$message = $accumulator->message();
echo "\n", $message->usage->outputTokens, "\n";
```

**The request.** `$client->messages->createStream()` takes named parameters: `model`, `maxTokens` and `messages`. Its return value is a stream, and a `foreach` loop yields the events one at a time.

**The live output.** A delta is one piece of content carried by an event. Two `instanceof` tests pick out the pieces of text: the event has to be a `RawContentBlockDeltaEvent`, and its `delta` has to be a `TextDelta`. When both hold, `$event->delta->text` is the fragment to print. Both classes are imported from `Anthropic\Messages`.

**The final message.** Every event, printed or not, is handed to `accumulate()`. The accumulator comes from `MessageAccumulator::forMessages()`, the factory for streams made through `$client->messages`. After the loop, the script confirms `isComplete()` and only then calls `message()`.

**The count.** Token usage sits on that finished message, so the last line reads `$message->usage->outputTokens`.